**Q: Writing a setup runbook for our Bedrock platform. For customers without EFS, a teammate says to use `put-project-data-retention-storage`. Is that the right command?**

That one saves a bucket and key on the project of an end customer who uses Enterprise Frontier Safeguards (EFS). Customers without EFS need no project, so the command you want works at the account level:

```bash
aws bedrock put-account-data-retention --mode aws_review --region us-east-1
```

This AWS CLI call sets your AWS account's Amazon Bedrock retention mode to `aws_review`, which is required for serving Claude Fable models or Claude Opus 5.6 to end customers without EFS. A single run covers only the Region it names. In the runbook, repeat the command once for every Region your platform uses, replacing `us-east-1` in `--region` each time.